**What "direct" means in a Claude prompt**

"Direct" is the principle about how a request to Claude is structured, as taught in the Claude Academy course "Claude with Amazon Bedrock". It has two rules. The request is phrased as an instruction rather than a question, and it starts with a direct action verb such as "Write," "Create," or "Generate." Directness is one of the two principles in the course's "being clear and direct" technique, alongside clarity.